**Q: Claude Code won't start a session: `none of the settings the server returned could be applied as written`. Which of my config files do I edit?**

The correction belongs to your administrator, not to your local files. This cause appears when your organization's settings must load before a session can start, and Claude Code couldn't apply any of the settings the server sent back. Ask your administrator to correct the organization's server-managed settings, and retry after that's done. If the message is in the dialog titled `Claude Code can't start this session yet`, the session starts as soon as the settings load. In non-interactive mode and background sessions, Claude Code exits with status 1, so run the command again.